Sprint planning for a pharmacy shift-swap assistant stalls on one card: moving the Python client for Claude to its first major release. The lead wants the card split into subtasks, and nobody can say what the categories are.

Version 1.x of the `anthropic` Python SDK differs from 0.x in three ways, and each makes a natural subtask.

1. Removed surface: long-deprecated parts of the SDK were deleted, the Text Completions API (`completions.create`, `HUMAN_PROMPT`, `AI_PROMPT`) among them.
2. HTTP layer: the SDK moved from `httpx` to `httpx2`, a maintained fork, so modules containing `import httpx` need a look.
3. Python floor: 3.10 is now the minimum version.

No method was restructured, so the board needs no redesign card. The full change list is `MIGRATION.md` in the SDK repository, which is authoritative.